What `code_execution_20260521` adds to the Claude API code execution tool is information for the model. Its tool description states that every Python cell in programmatic tool calling (sandboxed code calling the request's other tools) has a 90-second wall-clock limit, so Claude can budget cells that run long. The runtime is identical to that of `code_execution_20260120`. On Claude Haiku 4.5, which has no programmatic tool calling, the version behaves like `code_execution_20250825`.